Researching prediction market trades and the wallets behind them is the job of ten tools in the Polywhaler plugin for Claude. Three are named for trades: `get_trade`, `list_trades` and `list_wallet_trades`. Three more concern a wallet: `get_wallet`, `get_wallet_positions` and `get_wallet_score_history`. Two are named for clusters, meaning wallets that appear to be one trader: `get_wallet_clusters` and `list_clusters`. The remaining two are `list_aggregated_positions` and `add_to_watchlist`.